`display` is a setting within the Claude API `thinking` object. It defaults to omitted on Fable 5/5.1/5.2, Mythos 5/5.1/5.2, Opus 4.7+ and Sonnet 5+, which leaves the thinking text in the response empty. Setting it to `"summarized"` opts in to summarized thinking text, as in this Python SDK request:

```python
response = client.messages.create(
    model="claude-opus-5-6",
    max_tokens=16000,
    thinking={"type": "adaptive", "display": "summarized"},
    messages=[{"role": "user", "content": "What is 27 * 453?"}]
)
```